A create request (`"thread": {"type": "create"}`) is also the way to compact a conversation on Claude message threads, the beta Messages API feature enabled by the `message-threads-2026-08-12` header. A thread is append-only, so its earlier turns can't be swapped for a summary. Write the summary in your own code and start a new thread from it, sent as an ordinary message:

```json
{
  "thread": {"type": "create"},
  "messages": [{"role": "user", "content": "<your summary>"}]
}
```

Include `system` and `tools` on this request as well.